**Decision guide: giving Claude text that your Go application looked up**

Two choices come up when a Go program holds material that Claude should answer from: which content block to use, and where to put it.

*Which block fits the material?* A PDF can go to the Claude API as a document block, for example `anthropic.NewDocumentBlock(anthropic.Base64PDFSourceParam{Data: b64})`, where `b64` is the base64-encoded file. Passages that your own search step has already found fit the `search_result` block. That block exists so that developers can hand Claude their retrieved text, which supports retrieval-augmented generation (RAG, meaning answering from looked-up text) with citations.

*Where does the block go?* The Claude API accepts `search_result` blocks in two positions.

| Situation | Position |
|---|---|
| The application searches before it calls Claude and already holds the passages | In a user message |
| The search is a tool, and its output is being returned to Claude | Inside a tool result |

*What does the retrieval step need to return?* In the Anthropic Go SDK, the block is described by `anthropic.SearchResultBlockParam`, and its fields show what to keep from a search hit:

- `Source` is a string that says where the text came from, such as the URL `"https://docs.example.com/auth"`.
- `Title` is a string that labels the result, such as `"Authentication"`.
- `Content` holds the retrieved text.
- `Citations` holds the citation configuration.

A search index that stores a URL, a heading and a body for each entry supplies the first three directly:

```go
anthropic.ContentBlockParamUnion{OfSearchResult: &anthropic.SearchResultBlockParam{
    Source:    hitURL,
    Title:     hitHeading,
    Content:   []anthropic.TextBlockParam{{Text: hitBody}},
    Citations: anthropic.CitationsConfigParam{Enabled: anthropic.Bool(true)},
}}
```

Here `hitURL`, `hitHeading` and `hitBody` are string variables filled by your own search code, and the fourth field comes from the application's decision to request citations.